**Our Microsoft Foundry deployment of Opus is named `team-a-opus`. Do I have to rewrite our agents to use that name?**

Leave the agents alone and map the ID on the server. Agents on a self-hosted Claude Managed Agents server name models by Claude API ID. When a cloud account has the model under a different ID from the one the server sends, uncomment the `model_id_overrides` lines in that provider's sample settings and map the Claude API ID to the account's ID:

```yaml
inference:
  provider: foundry
  foundry:
    resource: my-resource
  model_id_overrides:
    claude-opus-5-6: team-a-opus
```

Both IDs must name the same model, because the server builds each request for the model that the agent names. This mapping is correct only if `team-a-opus` is a deployment of `claude-opus-5-6`.